Five of 10 correct for Claude Haiku 4.5, 10 of 10 for Claude Sonnet 5, and 10 of 10 for Claude Opus 5: these scores came from project reports with no risk section, where the expected top-risk answer was `null`. Both code and an LLM judge (a second model that checks answers) graded the 30 answers and agreed on every one, with no `unknown` verdicts. Newer models will score differently. The numbers are from the judge's first run in Claude Academy's Meridian eval demo, recorded in August 2026.